**Fail-loud runner behavior for missing fields**

Fail-loud is the pattern an eval runner for a Claude-powered application follows when a case succeeds but a required field is missing: it raises an error and leaves the row unwritten. This Python sketch runs before a row is saved, with an illustrative list of required fields:

```python
def check_row(row, succeeded):
    if not succeeded:
        return
    for field in ("cost_usd", "latency_s", "usage"):
        if row.get(field) is None:
            raise ValueError(f"successful case is missing {field}")
```

The exception stops the write, so the gap cannot slip into the results disguised as a measurement.